`skill/templates/tool_spec.md` is a Markdown template in Anthropic's single-agent-loop-kit repository on GitHub (anthropics/single-agent-loop-kit). It is used to specify a tool that an agent will call, and its first instruction is about timing: "Fill this in before writing the code." The heading leaves a `verb_noun` placeholder where the tool's name goes:

```markdown
# Tool: `verb_noun`
```

The kit, a reference implementation that is not maintained, helps move a multi-agent system toward one agent loop that loads skills and tools on demand.